**Q: My understanding is that we can send a DMCA takedown even though we never registered the copyright. Correct?**

Yes, according to the takedown skill in the ip-legal plugin of Anthropic's claude-for-legal repository. It states that registration with the US Copyright Office is not required to send a takedown notice. Registration still matters in two ways that the skill points out. It is required to file suit on a US work, and its timing, specifically whether it came before the infringement, controls statutory damages and fees. The skill's send mode asks for the registration number and date, if there are any, while it identifies the copyrighted work.